**Q: I already use AI tools at my startup. Is an "agent" actually different, or just a new label?**

Anthropic draws the line at autonomy. In "Building AI agents for startups," a Claude Platform article dated November 3, 2025, it argues that traditional AI tools need constant human direction before the information they produce becomes action. AI agents, in its account, can manage business processes on their own. That autonomy comes with human-in-the-loop oversight, meaning people stay involved in supervising the work. Anthropic calls the shift transformative for startups with limited resources, where founders wear several hats and never have enough hands for the work in front of them.